**Questions and answers about Claude's model menu and usage**

*Where is the model menu, and what is in it?*
It is next to the send button. From there you change two things: the model and its effort level.

*Which models exist?*
There are four, shown in the order Fable, Opus, Sonnet, Haiku. Capability, speed and the share of your usage limit they consume vary from one to the next.

*When would I change a setting?*
One reason is a result that misses the mark, for example when instructions were skipped, work was left unfinished or quality was too low. The other reason is excess: waits or answers longer than you need, or work you did not ask for. The model setting moves you up to a larger model like Opus or Fable, or down to a less capable one like Sonnet. The effort setting signals how hard that model should work.

*What counts against my usage limit?*
Everything Claude does counts. Usage is measured in tokens, which are small units of text, and tokens are spent when Claude reads your prompt, processes files, thinks and writes its reply.

*How do the two settings affect usage?*
The model sets the cost of each token, which is generally higher for more capable models. Effort influences the number of tokens a task uses. Higher effort produces more thorough responses, takes longer and uses your limits faster.

*I want to use less of my limit. Which setting should I change first?*
Lower the effort level. That changes cost and leaves the model's judgment and reasoning intact. Moving to a less capable model alters capability as well as cost.